**I figured Claude's built-in compaction summary would automatically keep whatever my task depends on. Do I really have to tell it?**

For a task with hard requirements, yes. Server-side compaction, the Messages API beta (`compact-2026-01-12`) that summarizes history once an input-token threshold is reached, ships with a default summarization prompt that is deliberately task-agnostic. It has no knowledge of which details your particular job can't lose. On a benchmark, for instance, it doesn't know that the original question and the answer-format instruction are the two essentials.

You supply that knowledge through the `instructions` field of the `compact_20260112` edit. A shortened Python example:

```python
{
    "type": "compact_20260112",
    "trigger": {"type": "input_tokens", "value": 200_000},
    "instructions": "Begin by restating the user's original question verbatim and in full.",
}
```